**Connector sign-ins in a shared Claude plugin**

Connector sign-ins aren't part of what **Share** passes along when you give a Claude plugin to people in your Team or Enterprise organization. If the plugin includes connectors, your own sign-ins to them aren't handed to the recipients. Each person you share with adds or connects the plugin's connectors using their own account.